**Q: Half our Claude Opus 4.5 output is plain HTML and half is React. Can a single motion instruction serve both?**

Yes. The Motion item in Anthropic's sample `<frontend_aesthetics>` system prompt snippet handles each case: for HTML it has Claude put CSS-only solutions first, and for React it calls for the Motion library when that library is available. The same item says where to spend the effort. One carefully orchestrated page load, with elements revealed in a staggered sequence through `animation-delay`, delights people more than micro-interactions scattered around the page.

```text
- Motion: Use animations for effects and micro-interactions. Prioritize CSS-only
solutions for HTML. Use Motion library for React when available. Focus on high-impact
moments: one well-orchestrated page load with staggered reveals (animation-delay)
creates more delight than scattered micro-interactions.
```